Section 2 of `backtests.md`, a file of Anthropic's Binder Gauntlet skill in the `anthropics/life-sciences` repository, covers developability. It gives a public reference panel of small-protein drugs with computed descriptor ranges. It also names three things to catch in round one for helical de novo designs: no tryptophan or tyrosine, which rules out an A280 measurement; deamidation-prone Asn and Asp motifs in the interface; and alanine-rich stretches that read as hydrophobic on sequence scales. The guide tells users to read their own dossier against these results.